**How far Claude reaches on your computer**

Granting a Claude Code cloud session a folder on your computer sets where commands start, and Claude can still get to files outside that folder. Whether it asks before acting depends on the session's permission mode. Commands run and files get edited with no prompt in auto mode. On macOS or Linux, commands can also run unprompted in plan mode.